**Claude Opus 5.6 under zero data retention: possible?**

*We have zero data retention and got "your organization or workspace must have data retention enabled" when calling Claude Opus 5.6. Is enabling retention the only way forward?*

No. When a Claude model requires 30-day retention, there are three ways to keep zero data retention on the Claude API:

- Use Enterprise Frontier Safeguards, provided your organization qualifies for it.
- For Claude Opus 5.6 specifically, check whether your organization can become eligible under legacy zero data retention (Legacy ZDR).
- Call a model that doesn't require data retention, such as Claude Opus 5.5.

The first two depend on your organization qualifying or becoming eligible. Enabling 30-day retention on a workspace is the alternative to all three, and it covers that workspace's requests to every model.